**Adding a marketplace while installing a Claude Code plugin**

A Claude Code user who wants a plugin from a particular marketplace can name both in a single command. Claude Code first offers to add the marketplace, and the plugin's installation comes after that offer. This form of the command was introduced in version 2.1.275 and is written `/plugin install <plugin> --marketplace <source>`, with the marketplace's source given after the `--marketplace` option.